**Q: Is it true that Doppel's developers use one Claude model to plan and a different one to do the work?**

Yes, many of them do. Anthropic's case study on Doppel, a company that builds defenses against phishing and social engineering, says its engineers code with agents daily, and many use Claude Fable for planning and Claude Opus for execution. The engineers also rely on Claude for code review and for code security. Claude appears in Doppel's own agents too: some of them are built on the Claude Agent SDK, which is the Anthropic product the case study lists for Doppel.